An appliance-repair help app pulls PDF manuals from manufacturers' websites. Its Java backend currently saves each manual to a temporary folder, uploads the copy to Claude Platform, and then deletes it. The developer would like to drop the temporary copy altogether.

That works because the Anthropic Java SDK can upload from an `InputStream`, including a stream opened on a URL. `MultipartField`, the class from `com.anthropic.core` through which the SDK accepts files, takes the stream as its value, along with a filename and a content type. The built field is passed to `FileUploadParams.builder().file(...)`, and `client.files().upload(params)` on the `AnthropicClient` sends it.

```java
FileUploadParams params = FileUploadParams.builder()
    .file(
        MultipartField.<InputStream>builder()
            .value(URI.create("https://example.com/path/to/file").toURL().openStream())
            .filename("document.pdf")
            .contentType("application/pdf")
            .build()
    )
    .build();

FileMetadata fileMetadata = client.files().upload(params);
```

`FileUploadParams` and `FileMetadata` are imported from `com.anthropic.models.files`.